One clarifying question is the ceiling when a teacher requests a math Check for Understanding, and even that one is reserved for answers that would alter the items. It may concern a grade that was neither given nor inferable, or a choice between two standards that both plausibly fit the topic. Item count, format and rigor are off limits as questions, and all remaining choices take silent defaults. Anthropic's `k12-check-for-understanding` skill sets these limits in Step 1 (Clarify).